**Q: Claude has picked a tool and given me its inputs. How do I run it on the MCP server from my Python client class?**

Pass the tool's name and the input parameters that Claude provided to the session's `call_tool()` method, and return what comes back:

```python
async def call_tool(
    self, tool_name: str, tool_input: dict
) -> types.CallToolResult | None:
    return await self.session().call_tool(tool_name, tool_input)
```

The name is a string and the input is a dict. `self.session()` returns the wrapper class's session, which is the MCP Python SDK's connection to the Model Context Protocol (MCP) server. The tool executes on the server. Note the return annotation, `types.CallToolResult | None`, which allows for either a result object or `None`. Your application then sends the tool's result back to Claude.